A help desk technician receives screenshots from several employees. Claude Desktop is telling them that their saved Claude Console sign-in will stop working after a future update, and the message includes an ID.

Claude Desktop v4.23118.0 (2026-11-05) added this dismissible in-app notice for third-party (3P) deployments. It appears where a device profile sets `forceLoginOrgUUID` and the organization behind the saved Claude Console sign-in is not on that setting's list. The ID in the notice is the organization's ID to add. Employees can dismiss the notice, but the list is what it warns about. The technician passes the ID to whoever maintains the device profile, and that person adds it to `forceLoginOrgUUID` if the organization should stay allowed.